# How to prepare a Microsoft Foundry deployment of Claude Desktop for February 16, 2027

Claude Desktop on 3P (Claude Desktop with a third-party inference provider) runs its sessions on Claude Code, whose built-in safety check reviews Auto mode actions when the provider doesn't. That check ends for all organizations on February 16, 2027, at 10 AM Pacific Time (18:00 UTC). Announcements refer to it as "client-side checks", and to the provider's review as "server-side checks". Complete these steps before that time.

1. **Test each model.** On one device, start a Code session in Auto mode, and repeat the test for every model that your users can select.
2. **Read the diagnostic report.** A pass is a report that shows a `verdict` line and no `no_verdict` line.
3. **Skip the setting that doesn't apply.** **Server-side Auto mode checks** has no effect with Microsoft Foundry, so ignore test instructions about it.
4. **Check your proxy when a result points at a gateway.** With Foundry, the gateway to check is the proxy that you set with a base URL key, if you use one.
5. **Update SSH hosts first** if you install Claude Code on them yourself.
6. **Update Claude Desktop to 19.9903.1 or later on every device.** Turns in Auto mode can fail on earlier versions once the check has ended.

If the provider still doesn't review actions for a model that your users need when the built-in check ends, turn off **Allow Auto mode** (`autoModeEnabled`). Auto mode then disappears from both the Claude tab and the Code tab after each user quits and reopens Claude Desktop.